**Unconstrained aging calls, according to the report-builder reference**

The data sources reference of the report-builder skill, in Anthropic's small-business plugin, says that an unconstrained QuickBooks aging call "fails on any real book." On a mid-size ledger, the accounts receivable (AR) aging summary returns well over a hundred thousand characters. That overflows the tool output limit, so nothing usable comes back. The reference stresses that this is not an edge case but the normal result for a business with a few hundred customers.